# Questions before adopting MCP tunnels on Claude Platform

**Are MCP tunnels generally available?**
No. On Claude Platform the feature is in research preview, and trying it starts with an access request at https://claude.com/form/mcp-tunnels.

**Do Claude Platform credentials apply to a Claude Enterprise tunnel?**
The Tunnels API token and headers described for Claude Platform are specific to it. Tunnels in Claude Enterprise come with their own tunnel credentials.

**What can be automated over REST?**
The Tunnels API at `/v1/tunnels` creates tunnels, lists them and archives them. It also registers CA certificates, and it can reveal the tunnel token or rotate it.

**Existing automation calls `/v1/organizations/tunnels`. Has it stopped working?**
That earlier Admin API surface carries a deprecation notice but keeps functioning during a migration window. Three values change when you migrate, including the scope of the token obtained through Workload Identity Federation (WIF):

| Item | Previous | Current |
| --- | --- | --- |
| Path | `/v1/organizations/tunnels` | `/v1/tunnels` |
| Beta header | `mcp-tunnels-2026-05-19` | `mcp-tunnels-2026-06-22` |
| WIF token scope | `org:manage_tunnels` | `workspace:manage_tunnels` |

**Is an in-house certificate authority needed?**
It is optional. The setup component for MCP tunnels creates certificates that already meet the requirements, and the detailed rules call for attention only when you issue certificates from your own PKI.

**What does the setup component generate, and how long does it last?**
There are two certificates with very different lifetimes. The CA uses ECDSA P-256 and remains valid for 5 years. The server certificate, which the MCP tunnel proxy presents during inner TLS, uses a 4096-bit RSA key, has a wildcard Subject Alternative Name (SAN) and expires after 90 days.